The morning after an online bookstore switched on the outbound proxy for its catalog agents on Kubernetes, the dashboards went flat. A review also showed that pods the team had blocked could now reach the agent server's API.

Both symptoms come from one change. Enabling the egress gateway, `cma-egress`, in the self-hosted Claude Managed Agents server Helm chart adds a network policy over the servers' pods.

That policy closes port 9464, the metrics port. If Prometheus scrapes it, set `server.telemetry.prometheus.scraper.namespace` in `cma-server-values.yaml` to the namespace where Prometheus runs.

The same policy admits every source on port 8400, the API's port. Network policies add up: one admitting policy is enough for a connection to pass, so the bookstore's own limit on 8400 stopped working. To keep such a limit, set `egressGateway.ownAPIPortPolicy: true`, and then allow Prometheus on 9464 in your own policies instead of setting `scraper.namespace`.